Anthropic's `diligence-grid` template enables Box and Google Drive by default. Teams that run iManage or Datasite as their primary data room flip the `default_config` in `agent.yaml`, and an Intralinks or Datasite data room needs an entry added to `mcp_servers` and `tools` with the matching MCP URL. The default column schema is the M&A diligence standard in `corporate-legal/skills/tabular-review/references/ma-diligence-columns.md`, which includes additions for tech/IP, healthcare, real estate, government contractor and regulated financial deals.